# Decision guide: can this NCR move on to root cause?

In Anthropic's claude-for-manufacturing plugin, a nonconformance report (NCR) travels from the `ncr-writeup` skill to the `root-cause-capa` skill under version 4 of the NCR contract, `shared/contracts/ncr.md`. That handoff occurs in chain 2, inspection to CAPA (corrective and preventive action), and in chain 5, supplier escape to alternate source. One field, `requirement_cited`, gates the chain and is required to proceed.

**If the violated requirement can be found,** cite it. A requirement is a specific dimension, spec, standard clause or customer requirement, and `requirement_cited` records it as an object with five keys:

```yaml
requirement_cited:
  source: "customer drawing"
  document: "4471-B-drawing.pdf"
  locator: "p2, datum B, 4x mounting holes"
  characteristic: "true position"
  stated_value: "0.002 in max"
```

**If the requirement genuinely cannot be located,** take three steps. Set `requirement_not_locatable: true`, leave `requirement_cited` null, and flag the NCR as blocking. This flag is the only condition under which `requirement_cited` may be null. The contract describes the result as "a complete and honest outcome."

**If a plausible requirement could be guessed,** do not enter it. The rule is "Never invent a requirement," and the contract does not count an asserted requirement as complete or honest.

The consuming skill backs this up. Because the contract holds that an NCR without a cited requirement is not an NCR, `root-cause-capa` blocks whenever the citation is missing and points back to `ncr-writeup`.